**We run on Claude Platform on AWS. Do I enable the Compliance API by sending a bearer token to api.anthropic.com like everyone else?**

The AWS version of the call looks different. On Claude Platform on AWS, the request goes to the regional host `aws-external-anthropic.$AWS_REGION.api.aws` and is signed with AWS Signature Version 4 (SigV4) from your AWS credentials. It carries a session token header and an `anthropic-workspace-id` header:

```bash
curl https://aws-external-anthropic.$AWS_REGION.api.aws/v1/organizations/compliance_settings \
    -H 'Content-Type: application/json' \
    -H 'anthropic-version: 2026-10-21' \
    --aws-sigv4 "aws:amz:$AWS_REGION:aws-external-anthropic" \
    --user "$AWS_ACCESS_KEY_ID:$AWS_SECRET_ACCESS_KEY" \
    -H "x-amz-security-token: $AWS_SESSION_TOKEN" \
    -H "anthropic-workspace-id: $ANTHROPIC_AWS_WORKSPACE_ID" \
    -d '{
          "state": {
            "type": "enabled"
          }
        }'
```

The path, `/v1/organizations/compliance_settings`, and the JSON body match the call on the Claude API.